**Questions and answers: Security posture attestations in the Compliance API Activity Feed**

*Which activity reports an attestation, and when is it written?*
The type is `org_security_control_attestation_updated`. An attestation is the value that an organization records for a security control on the Security posture page. The activity appears when someone records that value, changes it, saves it again or clears it, and also when the attestation ends automatically. These activities can be ingested into a security information and event management (SIEM) system.

*What credential reads them?*
A Compliance Access Key that covers the organization. Either of two scopes is enough: `read:compliance_activities` or `read:org_audit`.

*The feed shows nothing for a control last month. Did it stay the same?*
Silence proves nothing. Changes made while the Compliance API was off, or before the Activity Feed started recording these activities for the organization, are never added afterward. On rare occasions a change of any kind goes unrecorded.

*Where does the present state come from, then?*
The Security posture results endpoint gives current results. It can leave out a control that an activity names, so the two lists of controls do not always match.

*Can an alert fire when someone switches the Security posture page off?*
Not dependably. The feed does not record each time the page is turned off or on, so a detection rule should not be trusted to catch it.

*Can an analyst read the comment that explains an attestation?*
Not from the feed, which carries neither the comment nor any mark that one exists. Editing a comment takes a new save, and that save is recorded like any other save with the same value. The feed also does not say whether a control is automatic, manual or information-only.